A crash of the Claude Code process, or a setup failure after it started, reaches a self-hosted runner's `post-session` hook as `failed`. A normal exit, or the process exiting by itself after an archive or delete, arrives as `completed`. A session stopped or taken off the runner shows `interrupted`. The fourth value, `abandoned`, is set aside for a session that another runner claimed, though the hook currently doesn't run then. In Claude Code self-hosted environments (public beta, Team and Enterprise plans), these four values belong to `CLAUDE_RUNNER_EXIT_REASON`.